Noor coaches chess through an app and manages its agents with Anthropic's Terraform provider on the Claude API. Her credential is a service account key scoped to the whole organization, and the organization has several workspaces. She wants to know which one her Managed Agents resources will land in.

For that kind of key, the provider block decides. With a personal or service account key scoped to the organization, the `workspace_id` argument determines the workspace, and the credential doesn't. This differs from a credential for a single workspace, where the credential sets the workspace and `workspace_id` makes the provider stop if the two disagree.

Noor sets `workspace_id` in her provider block to the ID of the workspace she intends. She keeps the key itself out of the block, because anything written there also ends up in plan files.